Permissions look right, the key's name was pasted correctly, and the check in the Claude Console still fails. The developer of a Claude-based event-planning assistant had reused an encryption key made months earlier in Google Cloud and never touched its labels.

A missing label is enough to cause this. With customer-managed encryption keys (CMEK) on Google Cloud KMS, where Anthropic uses a key the customer owns, verification fails unless the key carries `anthropic-org-<ORGANIZATION_UUID>` set to `true`. The UUID is the Anthropic organization ID in lowercase, without the `org_` prefix. A new key gets the label at creation, and an existing key can be used only after it is added:

```bash
gcloud kms keys update <your-key-name> \
  --project=<your-project-id> \
  --location=<region> \
  --keyring=<your-keyring-name> \
  --update-labels=anthropic-org-<ORGANIZATION_UUID>=true
```

This gcloud CLI command keeps the key's existing labels.